An evolutionary biochemist has run out of ideas drawn from what she can see in her data. Everything present in her system seems to have a paper written about it already, and she wants a different place to look.

The scientific-problem-selection skill in Anthropic's Bio-Research plugin suggests looking at what is missing. Among its intuition pumps, which are systematic prompts for generating research ideas, #7 is named "Dogs That Don't Bark." It asks why something doesn't exist or doesn't occur, on the premise that "Absence can be as informative as presence." Its example questions include why some catalytically inactive enzymes persist through evolution and why certain cell types don't exist in certain tissues. The biochemist puts it to use by answering the prompt that the skill has Claude ask: "What absence puzzles you in your field?"